Daily totals for a grocery chain's Claude API usage look flat, the same height Monday through Sunday. The developer suspects that some of it comes from timed jobs, such as regenerating product blurbs, that could run at a discount without anyone noticing a delay.

Querying the Claude usage data with a finer `time_bucket_width` (the size of the time slices that usage is reported in) makes scheduled spikes visible where wide slices average them away. Those spikes are candidates for batch processing, whose ceiling is 50% of standard-tier spend that no one is waiting on.

A spike shows when requests arrive. It cannot show whether they can wait: a burst before dawn might feed shelf labels that store staff need at opening. The developer has to ask the application's owners which traffic tolerates delay, and group by `service_tier` to exclude what already batches.